CData Connect AI lists twelve tools in its Claude marketplace entry. In the order shown, they are:

- `getTables`
- `getSchemas`
- `getProcedures`
- `getProcedureParameters`
- `getPrimaryKeys`
- `getIndexes`
- `getImportedKeys`
- `getExportedKeys`
- `getColumns`
- `getCatalogs`
- `execData`
- `queryData`

Ten of the names begin with `get`, and the last two end in `Data`. The listing describes the product as a managed MCP (Model Context Protocol) platform that connects Claude to enterprise data sources.